**Briefing: questions about Zomato for Claude**

*What is listed?*
The Claude marketplace carries Zomato as a fast and easy service for ordering food online and having it delivered. Claude reaches it through the Zomato MCP server, which supplies a set of named tools.

*Which market does the listing refer to?*
India. By the listing's account, the server brings "India's largest food ordering experience directly into Claude."

*How does it help someone choose a meal?*
The listing names three steps. A user can find restaurants nearby that suit their taste, look through menus whose prices and ratings are up to date, and put together a cart in seconds.

*How many tools are there, and what are they called?*
The Zomato MCP server lists 11 tools. Seven of the names begin with `get_`:

- `get_saved_addresses_for_user`
- `get_restaurant_menu_by_categories`
- `get_menu_items_listing`
- `get_order_history`
- `get_order_tracking_info`
- `get_cart_offers`
- `get_restaurants_for_keyword`

Two begin with `bind_user_number`:

- `bind_user_number`
- `bind_user_number_verify_code`

The last two begin with other verbs and end in `_cart`:

- `create_cart`
- `checkout_cart`

*Which tool names refer to the cart?*
Three do: `create_cart`, `checkout_cart` and `get_cart_offers`.

*Which refer to menus, and which to orders?*
The word "menu" appears in `get_restaurant_menu_by_categories` and `get_menu_items_listing`. The word "order" appears in `get_order_history` and `get_order_tracking_info`.